**Q: I've never used `/eval-builder` in Claude Code. What happens the first time I run it?**

Claude walks you through three steps:

1. **Find past bugs.** Claude looks for pull requests that introduced a bug you fixed later and saves them as a test set.
2. **Test the review.** The `/code-review` command reviews every pull request in that set as it was at the time you merged it, and you see which bugs it catches.
3. **Fix the gaps.** You add a rule to `REVIEW.md` for the bugs that the review missed, then run the test again to find out whether the rule helped.

`/eval-builder` is in public beta and requires a Claude subscription and Claude Code v2.1.346 or later.